At a logistics company, finished changes wait for days before they ship, and the engineering director wants published numbers before proposing an automated reviewer to the finance team. Anthropic's case study on CodeRabbit, a code review platform that uses Claude, gives two figures that bear on the question. The first concerns speed: CodeRabbit with Claude delivered 86% faster code delivery, which the case study describes as a move from days to hours. The second concerns quality: code review issues were reduced by over 60%. Together the figures cover both how quickly code goes out and how many problems arise in review. In the proposal, the director should attribute the 86% and the over 60% to the CodeRabbit case study, since they are that document's reported results and were not measured on the logistics company's own code.